**`/onboarding`**

`/onboarding` is one of the slash commands in Anthropic's HR Plugin, a people operations plugin built mainly for Cowork that also works in Claude Code. It generates an onboarding checklist and first-week plan for a new hire.

```
/onboarding
```

The user provides the new hire's name, role, team and start date. In return the command produces a comprehensive onboarding checklist, a first-week calendar, a tool access list and a buddy assignment template.